# Pre-launch checklist: request settings for async tools

In the Claude Messages API, an async tool call can get a running result first (the work is in progress) and a late result afterward. The wait tool is the entry in `tools` that lets Claude wait on such calls. Check these settings before shipping.

**The wait tool**

- [ ] If you use a message thread, the create request that starts it declares the wait tool. Continue requests, meaning all later ones, can't send `tools`. Fixing an omission means replaying the conversation in a new create request with the declaration. Because that changes `tools`, some models need the `thinking` blocks left out.
- [ ] The wait tool is available after the last message of every request that has a running result or a late result. Without it, the request returns a 400 error.

**Tools that come and go (mid-conversation tool changes, beta)**

- [ ] Your dispatcher allows async calls to a custom tool that a `tool_addition` block defined.
- [ ] It still delivers late results after a `tool_removal` block withdraws the tool, since the call keeps accepting them.

**Fallback models**

These items cover any request with the wait tool, a running result, or a late result.

- [ ] Every model named in `fallbacks` supports async tools. One model that doesn't is enough for a 400 error.
- [ ] Any model that your own code falls back to, on the client side, supports async tools as well.
- [ ] If you send `fallbacks: "default"`, your code handles a refusal. The API skips fallback models without async tool support, and when none remains for the refusal's category, the refusal stands.